Package notifications in the Claude Agent SDK email agent demo do not show a tracking number, although the TypeScript handler of the Package Tracking Watcher listener looks one up and stores it in `trackingNumber`. The lookup scans the email body with `/\b[0-9]{10,}\b/` for a generic long number, then `/\b1Z[A-Z0-9]{16}\b/` for UPS, then `/\b[0-9]{12,22}\b/` for FedEx. The earliest pattern that matches supplies the result, and `null` signals that none did. The helper performing this search is `extractTrackingNumber(body)`.